`error.details.error_code` is the place in the response body that holds the specific error code when Get Bundle Domain returns one of its listed errors, such as `api_key_scope_missing` with HTTP status 403. Get Bundle Domain is the Claude API's beta Claude Tag endpoint that retrieves one network rule of a Bundle. Like any method, it can also return the Claude API's general HTTP errors.